**Microsoft Foundry shop here. I assumed both the big context window and fast mode for Claude Opus 4.8 were reserved for Anthropic's own API. True?**

Half true. When Claude Opus 4.8 launched on May 28, 2026, the 1M token context window was the default on Microsoft Foundry, as it was on the Claude API, Amazon Bedrock, and Google Cloud. All four platforms had it.

Fast mode, which generates output tokens faster, was the restricted feature. For Claude Opus 4.8 it was a research preview on the Claude API only, so Foundry, Bedrock, and Google Cloud did not offer it for that model at launch.